The command below removes three Anthropic variables from the terminal that runs Compose commands for self-hosted Claude Managed Agents:

```bash
unset ANTHROPIC_BASE_URL ANTHROPIC_API_KEY ANTHROPIC_AUTH_TOKEN
```

Run it during terminal setup, ahead of a Docker Compose redeploy of the old release. Any of the three that stays set is passed by Compose to your server, and the server then makes its model calls with that value.